A graduate student setting up a lab workstation sees that an example agent is described in a single Markdown file and wonders how settings and instructions can both live there, and where he will find the agent's identifier afterward.

In the Docker self-hosted sandbox demo of the `anthropics/claude-quickstarts` repository, the `ant` command-line tool splits `agents/sandbox-demo.md` in two. `ant apply` sends the YAML frontmatter, the block between the `---` lines, as the agent's configuration. The prose beneath it becomes the system prompt, the standing instructions the model receives. Afterward, `ant apply` writes the agent's ID and version into `claude-lock.json`.

He runs it once from `managed-agents/self-hosted-sandboxes/docker`:

```sh
ant apply .
```

That same command also creates the self-hosted environment and records its ID, so `claude-lock.json` is the file to open when he needs either identifier.